Rosa builds an internal tool that launches Claude Code for a retailer's analysts, and she wants it to block personal add-ons. She first tried a project settings file, and nothing changed.

The option is `allowManagedModsOnly`, from Claude Code's built-in `sec-default` plugin. It is read only from managed settings:

```js
$.settings.read({ source: "policy" })
```

The same entry in a person's, a project's or a `--settings` file neither turns it on nor off.

Rosa's tool is a host, so it can start Claude Code with `--managed-settings` and turn the option on there. It cannot turn it off. An administrator's own value under the current id, `cc-plugin-sec-default@builtin`, stands over the host's, `false` included. Where an administrator's managed settings apply and do not set `parentSettingsBehavior` to `"merge"`, the host's whole document is left out.